The `exp` claim marks when an agent identity token in self-hosted Claude Managed Agents stops being valid, and by default that is at most 5 minutes away. These tokens are signed JWTs that name an agent on its MCP calls. You stop an agent's tokens by removing the MCP server entry from the agent or by archiving the agent, but a token that has already been sent keeps working until `exp`.